**Moving an old chatbot off version 0.10.0**

Rosa inherited a customer chatbot pinned to version 0.10.0 of the Anthropic TypeScript SDK (anthropic-sdk-typescript). She could not find the messages endpoint in it, and the previous owner had been editing the server address in code before every deployment.

Both gaps trace back to one release. Version 0.11.0, released 2023-12-19, added the messages endpoint with streaming helpers. It also added support for reading the base URL, the address that the client sends requests to, from an environment variable.

Rosa should also look at version 0.14.0 (2024-02-13), which made messages generally available. That release marked the change as breaking, so code written against messages in versions 0.11.0 through 0.13.0 deserves a review when the project moves to 0.14.0 or later.